**Which AWS Agents skill area fits the task? A lookup guide**

The Claude plugin marketplace lists a plugin called AWS Agents, which is meant for building, deploying and operating AI agents on AWS. Its listing describes a broad set of skills. The table matches common needs to the skill area that the listing names.

| The need | Skill area in AWS Agents |
|---|---|
| The agent has to reach tools | Connecting tools via Gateway and MCP |
| More than one agent is involved | Multi-agent and A2A orchestration |
| The agent has to retain information | Memory |
| Policies have to be written | Cedar policies |
| The agent's quality has to be assessed | Evaluation |
| Its behavior has to be visible while it runs | Observability |
| Something went wrong and needs investigating | Debugging traces and logs |
| Incoming callers have to be authenticated | Production hardening: inbound auth |
| AWS permissions have to be set | Production hardening: IAM |
| Request volume has to be capped | Production hardening: rate limiting |
| Startup is slow | Production hardening: cold-start tuning |

A few abbreviations appear above. MCP is the Model Context Protocol, A2A stands for agent-to-agent, and IAM is AWS's Identity and Access Management.

The last four rows belong together. The listing groups inbound auth, IAM, rate limiting and cold-start tuning under the single heading of production hardening, whereas memory, Cedar policies, evaluation, observability and debugging are each named as separate items. A developer looking for help with rate limits would turn to the hardening skills, while one reading through traces and logs would turn to the debugging skills.